While browsing the Model Context Protocol (MCP) proposal queue, a graduate student named Ilya finds an entry with no SEP number and assumes someone filed it wrongly. The entry may be correct. MCP's SEP-3398, accepted on 2026-10-14, treats two kinds of entry in the SEP review queue differently, where a SEP is a formal MCP proposal.

An entry for formal review, the review that leads to a recorded vote, links to the canonical upstream SEP PR, which is the pull request in the main MCP repository. An entry for pre-review, an optional early discussion that gives only guidance, may point at an initial proposal. That proposal need not have an upstream SEP number yet, and its group's approval need not be complete. Ilya can check the requested review type recorded on the entry: for a pre-review, a missing number is allowed.